**I assume that if an ad runs in a different state, or we ship new rules, we can re-check it without paying for another Claude call. Correct? And what if the model can't tell something?**

Correct. In Anthropic's "Content policy enforcement with Claude" cookbook, re-checking content under a different placement or a new ruleset version costs nothing; the verdict comes from a plain Python rule engine with no model calls. Rules can be scoped to placement, as in the cookbook's example "only in New Jersey". On your second point, when the model couldn't determine something that a rule needs, the engine sends the submission to human review instead of guessing.